**Reading the post-summary prompt size from the response**

*Q: I'm building a "context used" meter for an agent on the Claude Messages API. One response lists 180,000 input tokens and also 23,000. Which one drives the meter?*

A: Use 23,000, the figure from the last entry in `usage.iterations`. With threshold compaction (beta, `compact-2026-01-12`), the final iteration's token counts reflect the effective context size once older content has been replaced by the summary.

```json
{
  "iterations": [
    { "type": "compaction", "input_tokens": 180000, "output_tokens": 3500 },
    { "type": "message", "input_tokens": 23000, "output_tokens": 1000 }
  ]
}
```

The 180,000 belongs to the `compaction` iteration, the sampling step that wrote the summary. It matters for billing, where you sum every entry, but the `message` iteration that follows shows the context after compaction.